**Q: Our MCP server takes an API key in a header. How do I give that to Claude Tag? I don't see a tab called Fixed headers.**

When you connect a server with Claude Tag's **MCP Connector** credential type, you normally select **Fixed headers**, enter the header, and click **Connect**. The tab has a different name if Claude detects that the server needs no sign-in: it's called **No sign-in**, and the header goes under **Additional headers (optional)**. Either way, use a key or token from an account made for Claude. Claude sends it in a request header, and nobody signs in. If the key or token expires, you have to replace the value yourself.